The Coinbase connector for Claude, which lets users view their Coinbase account in Claude, includes three order tools and two portfolio tools. The order tools are `coinbase_orders_list`, `coinbase_orders_get` and `coinbase_orders_fills`. The portfolio tools are `coinbase_portfolios_list` and `coinbase_portfolios_get`. Because the connector's access is read-only, users who want to preview or place trades do that in the Coinbase app.